Once you know one call in the Anthropic C# SDK, you know the pattern for requests to the Claude API: describe the request in an object, give it to the matching method, and receive a C# class instance back. The typing targets the documented API, though undocumented or not yet supported parts remain usable. The request object is an instance of a `Params` class. To get a `Task<Message>`, call `client.Messages.Create` on an `AnthropicClient` with a `MessageCreateParams`.

```csharp
using Anthropic.Models.Messages;

MessageCreateParams request = new()
{
    MaxTokens = 1024,
    Messages = [new UserMessageParam { Content = "Explain recursion briefly" }],
    Model = Model.ClaudeOpus5_6,
};

Message reply = await client.Messages.Create(request);
```